HTTP 200 with a body like the one below signals that the Claude API removed a User from an RBAC Group:

```json
{
  "rbac_group_id": "rbac_group_012rppKaSVsmTo6NqRDXQXNF",
  "type": "rbac_group_member_deleted",
  "user_id": "user_01WxYzAbCdEfGhJkMnPqRsTu"
}
```

The IDs shown are sample values, while `type` always reads `"rbac_group_member_deleted"`. The request that produces this success response is `DELETE /v1/organizations/rbac_groups/{rbac_group_id}/members/{user_id}`, named Remove RBAC Group Member, which belongs to the RBAC Groups API that only Claude Enterprise organizations can access.